**Setting plugin policy for developers on the command line**

An organization may want to allowlist the plugin marketplaces its developers use in the Claude Code command line, force-install a plugin there, or switch account sync on or off for it. The availability controls under **Organization settings > Plugins & skills** on Team and Enterprise plans govern plugins in claude.ai and Cowork, and command-line policy is handled apart from them. All three tasks are done through Claude Code managed settings.